Genius Council is a plugin listed in the Claude marketplace on claude.com, credited to Lex from SigmaStudioz. Its listing describes it as a way to put a real decision to ten named problem-solving habits and get one call back. The ten habits act as members of a council, and the plugin's stated result is a single verdict on the decision that was brought to it.